`@Schema` and `@ArraySchema`, the Swagger Core (OpenAPI 3) annotations in `io.swagger.v3.oas.annotations.media`, add type-specific constraints to the structured outputs JSON schema that the Claude Java SDK derives from a Java class. In this example, `@ArraySchema` sets `minItems = 1` on a list and `@Schema` sets the `date` format on a string.

```java
import io.swagger.v3.oas.annotations.media.ArraySchema;
import io.swagger.v3.oas.annotations.media.Schema;

static class Article {

    @ArraySchema(minItems = 1)
    public List<String> authors;

    public String title;

    @Schema(format = "date")
    public String publicationDate;

    public int pageCount;
}
```